**Setting up sessions that share an agent, environment and opening events**

A developer using the Claude API's beta Managed Agents may want each new session to run a chosen agent, use a chosen container configuration and receive the same opening events. The object that holds these settings is a deployment, and it is created with the Create Deployment endpoint:

```
POST /v1/deployments
```

None of the request headers listed for this call is mandatory. A client may send `anthropic-workspace-id`, `anthropic-beta` or `anthropic-version` with it.